**How to start the Zoom Meeting SDK for Web in the right order**

The Zoom plugin (partner-built/zoom-plugin in Anthropic's knowledge-work-plugins GitHub repository) has a troubleshooting guide for the Meeting SDK for Web. It traces three startup failures to a step that ran too early or out of order, so the sequence matters.

**Step 1: load the scripts.** With the CDN, use this exact order. Any other order can leave you with `ZoomMtg is not defined`.

```html
<script src="https://source.zoom.us/{VERSION}/lib/vendor/react.min.js"></script>
<script src="https://source.zoom.us/{VERSION}/lib/vendor/react-dom.min.js"></script>
<script src="https://source.zoom.us/{VERSION}/lib/vendor/redux.min.js"></script>
<script src="https://source.zoom.us/{VERSION}/lib/vendor/redux-thunk.min.js"></script>
<script src="https://source.zoom.us/{VERSION}/lib/vendor/lodash.min.js"></script>
<script src="https://source.zoom.us/zoom-meeting-{VERSION}.min.js"></script>
```

**Step 2: load the language before initializing.** When `init()` runs before the language has loaded, the SDK hangs or the interface appears in the wrong language. Put `init()` inside the `onLoad` callback.

**Step 3: join only after initialization succeeds.** A `join()` call made before `init()` has completed raises "Meeting not initialized" (Error 2). The `success` callback of `init()` is where the join belongs.

**Step 4: spell the password key for your view.** The SDK has two views. Client View, which uses `ZoomMtg.join()`, expects `passWord` with a capital W. Component View, which uses `client.join()`, expects lowercase `password`. The wrong spelling fails with a password error even when the password itself is right.

Steps 2 to 4 combined, in Client View:

```javascript
ZoomMtg.i18n.load('en-US');
ZoomMtg.i18n.onLoad(() => {
  ZoomMtg.init({
    leaveUrl: '...',
    success: () => {
      ZoomMtg.join({
        passWord: 'meeting123',  // Capital W!
      });
    }
  });
});
```